`PreToolUse`, the Claude Agent SDK hook event that fires before a tool call, can hold matchers of different scopes in a single list. The Python example combines an exact list for file modification tools, a regex for MCP tools whose names start with `mcp__`, and an entry with no matcher that skips tool-name filtering. Each hook name represents a callback you define. TypeScript uses objects such as `{ matcher: "^mcp__", hooks: [mcpAuditHook] }` in place of `HookMatcher`.

```python
options = ClaudeAgentOptions(
    hooks={
        "PreToolUse": [
            HookMatcher(matcher="Write|Edit|NotebookEdit", hooks=[file_security_hook]),
            HookMatcher(matcher="^mcp__", hooks=[mcp_audit_hook]),
            HookMatcher(hooks=[global_logger]),
        ]
    }
)
```